**Opus or Fable as the starting model for an agent**

Opus and Fable are the Claude models that the Claude Cookbook guide "Cost Optimization on the Claude API" (August 9, 2026) recommends for the first version of an agent. Starting there keeps a high intelligence ceiling, meaning the upper limit on how well the agent can reason. The guide advises pulling other cost levers, such as prompt caching and token management, before giving up any of the agent's overall reasoning capability by moving to a cheaper model.